**Any known bias in Anthropic's DRACO timing numbers for the "time matters" prompt?**

One is acknowledged. In those Claude Opus 5.5 runs, each agent's tool use went through an Anthropic-internal safety check that customer requests don't have, and it added time to each request in every configuration.

The effect isn't even, because request counts differed. On DRACO, the deep-research benchmark, the single agent without the urgency sentence and elapsed-time clock made about twice as many requests, and the team without them about a third more. More requests meant more added delay on the baseline side, so the check probably makes the DRACO time savings, such as the single agent's 47% on the typical task, look slightly larger.